**My parser treats `source` as a string when reading an RBAC Role from the Claude API. Why are there two `type` keys in the example, and what is `source` really?**

In the example response for Get RBAC Role (`GET /v1/organizations/rbac_roles/{rbac_role_id}`), `source` is a nested object rather than a string, and it carries a `type` field of its own. The role whose `display_name` is "Project Editor" looks like this in part:

```json
{
  "display_name": "Project Editor",
  "source": {
    "type": "built_in"
  },
  "type": "rbac_role"
}
```

The outer `type` is `"rbac_role"`, while `source.type` is `"built_in"`. Have your parser read `source` as an object. This beta endpoint is in the RBAC Roles API, available to Claude Enterprise organizations only.